The `api_key_ids[]` filter of the Usage and Cost Analytics API (beta, Claude Platform) returns all traffic that a key authenticated, no matter which identity gets the attribution. Passing the same `apikey_...` ID to `actor_ids[]` matches less: only requests attributed to the key itself. The difference matters for personal keys and service account keys, whose requests are attributed to the linked user or service account. A legacy workspace key has no linked identity and is its own `actor`.

```text
api_key_ids[]=apikey_01Rj2N8SVvo6BePZj99NhmiT
```